**We route Claude Code through Amazon Bedrock, and one team uses an LLM gateway. Does Anthropic's HIPAA configuration apply to those sessions?**

Neither route is eligible. Claude Code sessions aren't eligible for the HIPAA configuration when they connect through any of these:

- Amazon Bedrock
- Google Cloud's Agent Platform
- Microsoft Foundry
- Claude Platform on AWS
- a Claude apps gateway
- an LLM gateway, or any other custom `ANTHROPIC_BASE_URL`

Claude Code remains usable on these connections, but it doesn't apply the configuration. The eligible path is a Claude Enterprise account connecting directly to the Claude API. To learn whether your Business Associate Agreement (BAA) covers a session on an ineligible connection, see Anthropic's support article "Unified Claude Coverage for HIPAA customers."